**From a spoken plan to a team board in Claude**

Turning a messy plan, spoken aloud, into a timeline with owners and dates is something Claude can do on a board that a whole team works on in real time. The same board suits a retro meeting, where participants contribute notes and Claude can sort them into themes and draft each person's action items. Anthropic calls this shared brainstorming product Claude Whiteboards, and it is in beta.